Changing the `prefix` or `include_archived` filter between pages makes List Project Tag Values return `400`, because a cursor has to travel with the same two settings as the request that produced it. To move through a project tag key's values in this beta Claude Admin API endpoint for eligible Claude Enterprise organizations, keep both filters unchanged and copy `next_page` from the last response. That cursor goes in the `page` query parameter, whose maximum length is 48000.